`/regulatory-legal:customize`, a skill in Anthropic's claude-for-legal repository, tells Claude to begin by reading two files, the plugin's own config and the shared company profile one level up:

```
~/.claude/plugins/config/claude-for-legal/regulatory-legal/CLAUDE.md
~/.claude/plugins/config/claude-for-legal/company-profile.md
```

If the plugin config does not exist, or still contains `[PLACEHOLDER]` values, Claude is to tell the user that setup has not been run and that `/regulatory-legal:cold-start-interview` comes first. The skill's stated reason is that "customize is for adjusting a profile you already have."